Progress updates, the short messages in which a model tells the user what it found and what comes next, can seem scarce with Claude Fable 5.2. Over a long chain of tool calls the model sometimes produces little text for the user, and it may issue its first tool call without announcing its plan. Regular updates count most where a person is interacting with the agent. Before changing any prompt, confirm that the client is actually receiving the updates the model writes.